Five hosted MCP servers, none of which needs setup, are referenced from a single plugin's `.mcp.json` file. Their names are PubMed, Clinical Trials, NPI Registry, ICD10 Codes and CMS Coverage. The plugin that connects them is Claude for Healthcare, which Anthropic publishes in the anthropics/healthcare repository on GitHub as one bundle for healthcare work.